# Engineering's replies to the account team: EFS customer changes on Amazon Bedrock

Our company serves Claude to end customers through Amazon Bedrock and offers Enterprise Frontier Safeguards (EFS), which keeps retained prompts and responses in customer-controlled storage. Each EFS customer has their own Bedrock project linked to a user profile, the record identifying them to Anthropic. Here are answers to this week's requests.

**Customer A wants a different user profile.** We can't point their current project at another profile, because a linked project never moves. They would go through onboarding again with a new profile and a new project. Profiles shouldn't change, and if this one must, no second change should follow within the same 30-day period.

**Customer B is leaving EFS.** We will first route their requests without a project, and only afterward run `aws bedrock put-trusted-access-program-project-enrollment` with `--opt-in disabled`. Please tell them that without EFS, Amazon stores and reviews their retained requests. The same sequence applies to a customer who loses approval, so we track approval status for each one.

**Customer C is new to EFS but already has a profile they intend to keep.** No new profile is needed. We mark the existing one as eligible, and we use Anthropic's newest eligibility list, as for any new end customer.

**Customer D buys API access from us.** Their profile's access type is set to `passthrough`.

**Customer E uses Claude internally and also serves it to their own customers.** They need two user profiles, because only the internal use gets EFS.